**Q: Zoom Clips comments: how do I list them and delete one?**

The Zoom Clips API has two operations under its Comment tag, as listed in the Clips reference of the partner-built Zoom plugin for Claude:

```http
GET /clips/{clipId}/comments
DELETE /clips/{clipId}/comments/{commentId}
```

Listing a clip's comments takes only the clip's ID, `{clipId}`, in the path, and the operation ID is `Listclipcomments`. Deleting a comment takes two path values, the clip's ID and the comment's ID, `{commentId}`, and the operation ID is `Deleteacomment`. Note the casing of those operation IDs: only the first letter is capitalized, unlike other Clips IDs such as `GetClipById`.